**Example: `get_weather` called with inferred input**

A `get_weather` tool with a required `location` parameter illustrates how Claude, particularly Claude Sonnet models such as Claude Sonnet 5.6, might guess inputs in the Claude API. The user asks only "What's the weather?", and the response might contain this `tool_use` block (the structured tool call):

```json
{
  "type": "tool_use",
  "id": "toolu_01A09q90qw90lq917835lq9",
  "name": "get_weather",
  "input": { "location": "New York, NY", "unit": "fahrenheit" }
}
```

Neither the city nor the unit came from the user. Guessing is possible but not guaranteed.